# Dependency audit: why these MCP packages are in our manifests

Our quarterly review flagged several packages as possibly redundant. All of them support the client-side MCP helpers, the Anthropic SDK functions that convert between Model Context Protocol (MCP) types and Claude API types for services that hold their own MCP client connection. The helpers are designed to work beside an MCP SDK, so two families of packages per service are expected.

**Java indexer.** Flag: "two Anthropic artifacts." Verdict: keep both. `com.anthropic:anthropic-java:3.27.0` is the base SDK, and `com.anthropic:anthropic-java-mcp:3.27.0` holds the helpers. The second is added alongside the first in Gradle or Maven and doesn't replace it. The helper artifact also explains why this service can't target Java 8 as the base SDK can: it requires Java 17 or later.

**C# gateway.** Flag: `Anthropic.Mcp` and `ModelContextProtocol` look like duplicates. Verdict: keep both. `Anthropic.Mcp` is the separate package of helpers, and the MCP client comes from the official `ModelContextProtocol` package.

**Go agent.** The helpers are the `mcp` subpackage of the Go SDK, which builds on the MCP Go SDK. Keep.

**Python jobs.** Flag: brackets in `anthropic[mcp]`. They select the `mcp` extra, where Python's helpers are included. The extra sets a floor of Python 3.10.

**PHP site.** `mcp/sdk` is the official MCP PHP SDK, which the helpers use. The install line is:

```bash
composer require "anthropic-ai/sdk" "guzzlehttp/guzzle:^7" "mcp/sdk"
```

**Ruby app.** The `mcp` gem is the official one, and the Ruby helpers use it. It arrives with the Anthropic gem:

```bash
bundle add anthropic mcp
```

**Result.** No packages are removed.